A first-grade teacher with several Vietnamese-speaking students names that language in her request and hopes for handouts that six-year-olds can follow. In Anthropic's anthropics/k12-teacher-skills repository, the `k12-lesson-plan-creation` skill's file `rendering/claude-artifact.md` asks Claude for warm, visual, generous handouts that are instantly clear about what to do first. It calls for big, friendly type for young readers, a place of honor for the rule or big idea, and open room to write. Because she named a language, a home-language gloss goes beside key words.

Color, illustration, picture cues and emoji are welcome. The Design type, from which the lesson's canvas is created, has a "never emoji" rule, but the file explains that this rule is about icons in polished design work. Picture cues on a child's page are fine, it says, and they print fine.